**I'm brand new to this. I built a little call page with the Zoom Video SDK for Web, and my tester says her microphone does nothing. What should I ask her to try?**

Ask her to try three things, which are the solutions that the Video SDK web reference in the Zoom plugin for Claude (anthropics/knowledge-work-plugins) gives for a camera or microphone that isn't working. She should check the browser's permissions, found under Settings → Privacy → Camera/Microphone. She should close any other apps that are using the device. She can also try a different browser. The first two steps match two of the causes the reference lists: browser permission was denied, or another app is using the device. Its third listed cause is that no hardware is available.